**Q: I look after about 400 Windows laptops and we just moved to a Claude Team plan. Do I have to walk everyone through installing the desktop app, or can I push it out?**

You can push it out. Administrators on Team or Enterprise plans can deploy Claude Desktop for Windows automatically across the organization and manage both installations and updates centrally. Anthropic provides MSIX packages (a Windows app package format) for this, and they can be distributed through Microsoft Intune, SCCM, Group Policy, or PowerShell.

For a silent rollout, where employees see no prompts and click nothing, hand the MSIX package directly to your enterprise management tool. The user-friendly installer on the download page is meant for individual installations, and it shows a Windows UAC prompt when installing with full features.